**Questions and answers about Taskaid**

*Which Claude marketplace plugin describes itself as task management between a user and their agents?*
That plugin is Taskaid. Its marketplace listing opens with the words "Task management between you and your agents."

*Did Anthropic make Taskaid?*
The listing credits a different company. Its maker line reads "Made by Satria Technologies Private Limited". Anthropic is named in a separate mark on the same entry, "Anthropic verified".

*What does Taskaid keep connected?*
By the listing's account, it keeps three things connected: work, context and next steps.

*Is Taskaid described as working within a single conversation?*
The description reaches further than that. It says the plugin keeps those three things linked "across conversations and assistants", which covers both multiple conversations and multiple assistants.

*What has Satria Technologies Private Limited listed in the Claude marketplace?*
The company is the named maker of Taskaid, the task management plugin marked "Anthropic verified".

*Where is the Taskaid listing?*
It sits among the plugins in the marketplace on claude.com, at https://claude.com/marketplace/plugins/taskaid.